Game developer Marcus keeps Claude Code at a modest reasoning level, but now and then one physics glitch deserves much more thought. His workaround is to raise the setting, ask, and lower it again.

The `ultrathink` keyword saves those steps. Besides requesting deeper reasoning for one turn, it raises that turn to `xhigh` effort, the level for deeper reasoning at higher token spend, when typed in one of these places:

- The terminal prompt, with Claude Code v2.1.311 or later
- VS Code's chat box, with v2.1.316 or later
- A local session in the desktop app's Code tab, with v2.1.316 or later

In the terminal, the word shows in rainbow colors when it can raise the turn, and it shows in rainbow colors in VS Code too. Marcus's session effort setting stays as it was.